**The `write` call succeeded, then the process was killed**

*Logs show the agent's `write` to a memory file returned fine. The worker process got killed a few seconds later, and the memory isn't in the store. Wasn't it saved?*

It was saved only on disk. In a self-hosted sandbox for Claude Managed Agents (beta), `write` and `edit` change the local copy of a memory, and the store receives the change when the worker uploads it later. A worker that is killed instead of being stopped gracefully runs no teardown, so edits it hadn't synced are lost. The store directories under `/mnt/memory/` also stay behind. Those leftovers matter, because a worker fails a work item if anything already exists at a store's mount path. A graceful stop uploads new and changed files and removes the directories.